**Our CLI tool should print a different hint for a wrong key, a faulty request and throttling. Which Claude exceptions map to those? We use TypeScript.**

Each of the three has its own class in the Claude TypeScript SDK (`@anthropic-ai/sdk`), available on the default `Anthropic` import:

| Situation | Class |
|---|---|
| Invalid API key | `Anthropic.AuthenticationError` |
| Bad request | `Anthropic.BadRequestError` |
| Rate limiting | `Anthropic.RateLimitError` |

Test for them with `instanceof` in the `catch` block around your `client.messages.create` call. For a rate limit, the hint to print is to retry later. For a bad request, show `error.message`, and for an authentication failure tell the user that the key is invalid. All three extend `Anthropic.APIError`, so add a check for that base class after them to cover the remaining API errors.